**Worked example: following the returns subagent through an audit**

The returns subagent in the support-desk example of anthropics/single-agent-loop-kit shows how a verdict, a prompt finding and an eval gap relate. All three come from the plan written by the audit of 2026-10-08.

The first step is the verdict. Returns is a fixed procedure and a policy over three API calls, and its traces show a median of 2,674 input tokens, or about 2.7k per call. Nothing in it needs its own context, so the audit marked it "fold" with high confidence, meaning its work moves into the main agent. The account subagent, two lines of prompt over three API calls at about 1k tokens per call, got the same verdict and confidence.

Reading the prompt came next. Its hard limit, "NEVER create a return unless eligible", existed only as prompt text, since `backend.create_return` did not check eligibility. The plan calls for moving that limit into the tool. It also places the return reason list in the tool schema as an enum and drops the "Remy" persona with its forced greeting.

The last step is asking whether the eval covers this behavior. The agreed metric was golden task completion: 12 end-to-end tasks in `evals/golden.jsonl`, run with `evals/run_eval.py` and graded on backend actions and reply text instead of the route. Tags give per-agent slices, and the returns tasks are t04-t06. Two of the gaps the plan noted concern returns. None of the 12 tasks asked to return an order that had not been delivered, and none had a customer push for an ineligible return. The third gap concerned replies: no task verified that a full street address stays out of them.